# Questions and answers: two kinds of credits on the Claude Team plan

The word "credits" refers to two separate things on a Claude Team plan, and they affect the bill differently.

**What are usage credits?**
Usage credits concern usage beyond seat limits. If they are enabled, the organization's bill may include charges for use that exceeds those limits.

**What are monthly API credits?**
These are credits for the Claude API that arrive every month as part of the plan.

**Is Team the only plan with monthly API credits?**
No. The Claude Max and Ultra plans include them too.

**Does each Team member receive a separate API balance?**
No. On Team, the credits belonging to all seats go into one shared monthly balance.

**Is there a limit on that shared balance?**
Yes, it is capped at $500.

**Will Claude API usage show up as a charge on the Team plan?**
It won't. That usage is never charged to the Claude plan.

**Which kind should be checked when a bill has charges beyond seats?**
Usage credits are the place to look, since they are the kind that can add charges for going past seat limits when enabled.

| | Usage credits | Monthly API credits |
|---|---|---|
| Applies to | Usage beyond seat limits | The Claude API |
| Effect on the Team plan bill | May add charges if enabled | Usage is never charged to the plan |